# Briefing: looking after the host that runs self-hosted sandboxes

**Subject.** The self-hosted sandbox demos in anthropics/claude-quickstarts run Managed Agents sessions on a machine the user operates. `./start.sh` builds the image and polls for work, and each claimed session gets its own sandbox. This briefing covers upkeep that falls on the host's operator.

**Disk use.** Per-session `/workspace` Docker volumes accumulate under the names `shs-ws-*` and `shs-mem-ws-*`. They are never removed automatically, so they can fill the disk. The remedy is `docker volume rm`, applied to the volumes of dead sessions.

**Networking under rootless Docker.** A container may be unable to reach a service on the host. In that case, start the sandbox side with an extra Docker argument:

```sh
SANDBOX_DOCKER_RUN_ARGS="--add-host=host.docker.internal:host-gateway" ./start.sh
```

The container should then address the host as `host.docker.internal`.

**The OpenShell gateway.** This part applies only to the `openshell/` demo, which runs sessions in NVIDIA OpenShell sandboxes confined by `policy.yaml` and depends on a gateway service. On Linux, its log is read with:

```sh
journalctl --user -u openshell-gateway
```

The gateway's config file is `~/.config/openshell/gateway.toml`. It opens with `[openshell]` and `version = 2`.

**Timing of restarts.** Every running sandbox stops when the gateway restarts. The demos' runbook therefore says to restart it when no session is live.